**Renaming a Remote Control session**

A Remote Control session in Claude Code can be renamed from claude.ai or from the Claude app. When that happens, Claude Code applies the same name in the CLI, so the session has one name in both places. This behavior requires Claude Code v2.1.221 or later. The desktop app offers another route outside the terminal, since a session can be renamed there too.